**`hookSpecificOutput` in `UserPromptSubmit` JSON**

`hookSpecificOutput` is the nested object in a Claude Code `UserPromptSubmit` hook's JSON output that holds `hookEventName`, `additionalContext`, `sessionTitle`, and `suppressOriginalPrompt`. The `decision` and `reason` fields don't go in it; they stay at the top level of the object. A response that uses every one of these fields looks like this:

```json
{
  "decision": "block",
  "reason": "Explanation for decision",
  "hookSpecificOutput": {
    "hookEventName": "UserPromptSubmit",
    "additionalContext": "My additional context here",
    "sessionTitle": "My session title",
    "suppressOriginalPrompt": true
  }
}
```